**Clearing out old chats on Team and Enterprise plans**

A mechanical engineer named Tomás has months of Claude conversations behind him: unit conversions, draft emails to suppliers, and a few abandoned experiments. His company is on the Claude Enterprise plan, and the clutter makes the useful conversations harder to spot. He wants the throwaway ones out of sight.

Deleting chats does this. Users on Claude Team and Enterprise plans can delete their chats, which removes them from the conversation history visible in the product. Tomás can delete the conversations he no longer needs and keep the rest.

The action has a limit. It concerns what he sees in his history, while Anthropic also retains data in its backend systems. Tomás should therefore treat a deleted chat as removed from view, not assume that a tidy history means Anthropic holds no data.